scvi-tools works best with 1,500–5,000 highly variable genes (HVGs), according to the data preparation reference in the scvi-tools skill of Anthropic's Bio-Research plugin. The examples in that reference pick 2,000 genes by passing `n_top_genes=2000` to `sc.pp.highly_variable_genes`. The AnnData object is then cut down to the genes marked in `adata.var['highly_variable']`:

```python
adata = adata[:, adata.var['highly_variable']].copy()
print(f"After HVG selection: {adata.shape}")
```